API version defaults in Anthropic's client SDKs are set by the SDK's major version. One major version sends one Claude API version by default. Moving to a newer API version, `2026-10-21` for example, is done by upgrading to a new major version of the SDK. The rule applies to the client SDKs as a group: Python, TypeScript, C#, Go, Java, PHP, Ruby, and the beta Rust SDK.